Dana freelances on web projects and has fallen into a tiring loop when tests fail. She asks an assistant what to try, copies the suggested command, runs it herself, then pastes the output back so the assistant can see what happened. One bug can take a dozen round trips.

Claude Code removes the relay step. It is a coding assistant that lives in the command line, and it has terminal access, which means it can run commands directly from the conversation. Dana starts it by typing `claude` and asks it to run her test suite. The command is run from within that conversation, so she is no longer the courier between two windows. Claude Code can also search, read and edit project files, so she can ask it to look at the failing code in the same place.